**Q: A colleague told me the Zoho Show plugin for Claude has just one data tool, a plain update. Is that all there is?**

Your colleague has undercounted. The Zoho Show plugin's listing in the Claude marketplace shows three presentation data tools, all starting with `createSdkPresentationData`:

- `createSdkPresentationDataBatchUpdate`
- `createSdkPresentationDataUpdate`
- `createSdkPresentationDataValidate`

The plain update your colleague mentioned matches `createSdkPresentationDataUpdate`. Beside it sit a second tool named for batch updates and a third named for validation. These three make up the Data group, which is the smallest of the three groups of `createSdkPresentation` tools in the Zoho Show plugin. The other two groups are Anchoring and Slide.